Suppose a Claude Managed Agents session should run in the cloud with limited network access. That choice is made on the environment, which a session names by ID when it starts. In C#, two nested objects express it: the outer one selects the cloud configuration and the inner one selects limited networking.

```csharp
var environment = await client.Beta.Environments.Create(new()
{
    Name = "my-dev-env",
    Config = new BetaCloudConfigParams { Networking = new BetaLimitedNetworkParams() },
});
```

The types are `BetaCloudConfigParams` and `BetaLimitedNetworkParams`, handed to the beta method `client.Beta.Environments.Create`.